`GET /v1/compliance/organizations/{organization_id}/settings` is the organization settings endpoint of the Claude Compliance API. It requires the scope `read:compliance_org_data`, which the other organization endpoints also use, and it accepts the read-only audit scope `read:org_audit` as an alternative. The retirement of `read:compliance_org_settings` changes nothing for a key that already carries `read:compliance_org_data`.